Sensitive data and consequential decisions each have a recommended precaution under Claude's computer use tool. For data, avoid giving the model things like account login information, which guards against information theft. For decisions, ask a human to confirm anything that might have meaningful real-world consequences, along with any task requiring affirmative consent. Accepting cookies, completing financial transactions and agreeing to terms of service are examples of such tasks.